A vendor of dental scheduling software hosts many clinics as separate tenants behind one MCP server. One customer asks whether agents from its self-hosted Claude Managed Agents deployment can get tokens for that server, and the vendor's developer is ready to switch it on.

The feature in question is workload authorization grants, JWTs that the deployment signs and trades for access tokens, and this setup is one where grants shouldn't be accepted yet. An authorization server should not accept them when it serves several tenants or when the MCP server does. The same applies when it can't make one of the required checks, such as those on `typ`, `agent_id`, or `resource`, with Keycloak and its dedicated setup as the one exception.

In those cases the deployment's operator first asks their Anthropic account team. The vendor should send its customer's operator there.